A team completes every screen of the Claude Console setup for an Azure App Service app with a managed identity, and the token exchange still fails. One thing to check is the new federation issuer's accepted token lifetime. Managed identity tokens call for `max_jwt_lifetime_seconds` of `86400`, a limit that also keeps a leaked Entra token exchangeable for longer. The edit can be made through the Admin API or on the Workload identity page's **Issuers** tab. It is a separate step because the **Microsoft Entra** tile of the **Connect workload** wizard sets `7500` and has no input for it during creation.